Claude can get past a sign-in during a browser task without viewing the credential, because 1Password fills the login or the one-time code where Claude cannot see it. The access does not outlast the work, since the end of the task is also the end of the access. Both rules describe the 1Password integration for Claude, which Anthropic released in beta on Mac on July 16, 2026.